**Q: For one request I want Claude to answer with no tool calls. Can I just omit `tools` that time?**

Don't omit it. On Claude API models with preserved thinking, such as Claude Opus 5.5 or Claude Sonnet 5.6, removing tools from the `tools` parameter invalidates the thinking already in the conversation, because `tools` precedes all of that thinking. Send `tools` exactly as before and switch tool use off through `tool_choice` on that request:

```json
{
  "tool_choice": {"type": "none"}
}
```

This fragment goes alongside your usual request fields. It turns tools off for the request that carries it, while the tool definitions stay identical to what earlier requests sent, so the existing thinking stays valid.